Box, an Intelligent Content Management platform, found in its model evaluations that Claude Opus 5.5 used a third of the tokens that Claude Opus 5 did to reach the same level of quality. Box grades the deliverables of AI agents on expert-built test cases with weighted rubrics, and it tracks tokens on the same runs that it grades.